`request_json_values_limit_exceeded` is an HTTP 400 error code from the Claude Messages API (`POST /v1/messages`). It means that the request body holds more JSON values than the limit. Each string, number, boolean, null, array and object counts as a value at any depth of nesting, while object keys do not count. Send a request with fewer values.